JetBrains selected Claude in Amazon Bedrock after evaluating multiple AI models. Anthropic's case study gives two grounds for the choice: Claude's performance in code-related tasks, and the benefits of Amazon Bedrock as AWS's fully managed service. Among those benefits was the Converse API that Amazon Bedrock provides, whose minimal customization requirements created substantial development efficiencies for JetBrains.